**Q: Cheat sheet request: what does each Claude Platform technique for trimming tool overhead cut?**

There are four, each with its own target:

- **Tool search** cuts the tool definitions loaded upfront. Claude finds deferred tools on demand.
- **Programmatic tool calling** cuts `tool_result` roundtrips. Claude writes one script that makes several calls in Anthropic's code execution sandbox.
- **Prompt caching** cuts the token cost of tool definitions repeated across requests. The token count in context stays the same.
- **Context editing** cuts old `tool_result` blocks from the conversation history.

Tool search and prompt caching deal with definitions, while programmatic tool calling and context editing deal with results, meaning the `tool_result` blocks that return tool output to Claude.